**Telling Claude that a tool failed**

A Ruby client for the Model Context Protocol (MCP) should not count on an exception to reveal a failed tool call, since the failure can be reported inside the result itself. The client therefore inspects every result and passes the failure status on to Claude. The two sides spell the flag differently: MCP results use `isError`, while the `tool_result` block for Claude uses `is_error`. The "Build an MCP client" Ruby tutorial extracts both the content and the flag with `dig`:

```ruby
result.dig("result", "content")
result.dig("result", "isError")
```